# Planning memo: adding roles and groups to an Activity Feed export

**Current state.** Our export reads `GET /v1/compliance/activities` on the Claude Compliance API with a Console Admin API key (`sk-ant-admin01-...`).

**Goal.** We want the same job to read roles and groups.

**Why the present key falls short.** Roles and groups belong with the organizations, effective-settings and Security posture endpoints, whose scope is `read:compliance_org_data`. A key created on the Admin keys page of the Claude Console can't hold that scope. We need a Compliance Access Key (`sk-ant-api01-...`) with it selected.

**Why not reuse the chat export's key.** That Compliance Access Key was created with `read:compliance_user_data` only. A groups call with it would return this 403:

```text
Missing required scopes. Got: ['read:compliance_user_data'] Needed one of: ['read:compliance_org_data', 'read:org_audit']
```

Our two existing keys illustrate both common causes of the organization data error: an Admin API key, and a Compliance Access Key made without the scope. Editing the second is impossible, since a Compliance Access Key's scopes can't change after creation.

**Keeping the feed working.** If the new key also serves the Activity Feed, it should include `read:compliance_activities`. A Compliance Access Key with neither that scope nor `read:org_audit` receives a 403 there. The alternative is to leave the feed on an Admin API key that carries the scope.

**About `read:org_audit`.** `Needed one of:` marks a read endpoint that accepts any listed scope, and the list includes this read-only audit scope, which covers every Compliance API read endpoint. Delete endpoints instead print `Needed:` with the scope they require.

**Proposal.** Create one Compliance Access Key with `read:compliance_activities` and `read:compliance_org_data`.